# Lazy authentication in Claude connectors

A connector links Claude to an outside service through an MCP (Model Context Protocol) server. When a connector uses OAuth sign-in, the usual behavior is to ask every person to sign in the moment they add it. Lazy authentication, also known as mixed auth, postpones that step. Claude connects to the MCP server, lists its tools, and starts calling the tools that need no account straight away. Sign-in is requested only when Claude calls a tool that depends on the person's account.

The pattern is meant for servers where part of the toolset works without knowing who the user is. A store is a typical case: anyone can browse its product catalog, but an order history belongs to one customer. The challenge that the server sends to set off the sign-in prompt follows the MCP authorization specification.

From the user's side, the sequence has four stages:

1. The user adds the connector, and Claude calls its public tools without prompting for sign-in.
2. A request needs the user's account, so Claude calls a protected tool. The server refuses the call, and a **Connect** card appears inline in the conversation.
3. The user clicks **Connect** and signs in to the service in a popup.
4. Claude repeats the same tool call automatically with the new token, and the turn carries on with its context intact.

One exception changes the middle stages. If the user's organization has configured Enterprise Managed Auth for the connector, the server's refusal leads to a silent token exchange rather than the **Connect** card. Claude still retries the tool call on its own, and the user never sees a prompt.